For prepping, editing, clipping and publishing videos and podcasts with Claude, the Claude marketplace offers a connector from a video and podcast platform. That platform is Riverside, which the listing describes as "an end-to-end platform for creating videos and podcasts." The connector's page is at claude.com/marketplace/plugins/riverside-connector and names tools for working on recordings, among them `editing_cut_time_ranges` and `editing_apply_brand`.